Claude Code, Anthropic's coding assistant for the terminal, offers several kinds of help. It can edit files. It can fix bugs. It answers coding questions that a developer asks, and it helps with development workflows. All of this happens from the command line, where the assistant runs, so changing code and asking about code are handled by the same tool.